Lena, a junior developer at an accounting firm, has a Python script that subtracts one spending figure from another after looking up a colleague's ask for a higher cap. It stops with a type error, because the two values are text.

That matches the example response of Get Spend Limit Increase Request, a beta organization endpoint of the Claude API. Inside `spend_summary`, monetary values are strings, not JSON numbers: `amount` is `"50000"`, `period_to_date_spend` is `"12050.5"`, and `currency` is `"USD"`. Lena converts them before calculating:

```python
from decimal import Decimal

spend_summary = {
    "amount": "50000",
    "currency": "USD",
    "period_to_date_spend": "12050.5",
}
difference = Decimal(spend_summary["amount"]) - Decimal(spend_summary["period_to_date_spend"])
```

The fractional part in `"12050.5"` is the reason she picks `Decimal` over `int`.